A release manager at a game studio is checking which codebases Claude may change and which it may only read when the team works with it in Slack. One project was renamed last month, and another lives under a developer's own GitHub account.

Get Bundle Repositories, a Claude Tag endpoint in the beta Organization API, answers most of her question. A Bundle is the package attached to Slack channels or workspaces, and this call returns the GitHub repositories it grants Claude write access or read-only access to:

```
GET /v1/organizations/claude_tag/bundles/{bundle_id}/repositories
```

Repositories appear by their current names, so the renamed project shows its new name. Two kinds of access are left out of the reply: access to a personal account's repositories, and access that Claude's GitHub App cannot use now. The developer's own repository therefore won't be listed even if access exists.